For small delegated tasks, a wedding-planning service is used to seeing a message come back from the helper agent. Its developer reuses that listener for a big job comparing two hundred vendor quotes, and the listener never fires when the job ends.

The big job is a workflow run, started through dynamic workflows in Claude Managed Agents (beta), and a run doesn't report its end with `agent.thread_message_received`. A client waiting for that event from the run will wait indefinitely.

What the client can see is `workflow_run.status_ended`. After it, the server sends the agent an ending notice, and the agent takes a turn on that notice. The notice is not an event on any stream, although the events of the agent's turn are. The service should watch for `workflow_run.status_ended` and then read the agent's following turn.